**Request and response bodies at a self-hosted Agent Proxy**

Request and response bodies aren't part of the check today. The check is the description of a request that a Claude Tag self-hosted Agent Proxy, a public beta proxy in your own network, sends Anthropic before forwarding. Bodies pass directly between the proxy and the host, except in GitHub traffic the proxy relays to Anthropic. A host that belongs to Anthropic is another case: the request, body included, reaches Anthropic or the provider serving the site. A third-party provider serves `code.claude.com/docs` and `claude.com/docs`, for example.